**Design note: a research agent that searches the web and sends email**

This agent uses the Claude API with two tools: server-side web search and a user-defined `send_email` function. The team considered the SDK tool runner (beta), which drives the tool-use loop on the application's behalf, and identified two behaviors to plan for.

**Paused turns.** Web search runs inside a sampling loop on Anthropic's servers. When that loop hits its iteration limit, the response's `stop_reason` is `"pause_turn"` and another request is needed. Starting with `anthropic` 1.1.0 for Python and `@anthropic-ai/sdk` 0.121.0 for TypeScript, the runner sends that request itself, and each resume counts toward `max_iterations`. Older releases stop at the paused turn, hand it back as the final message and raise no error, so unfinished work could pass for an answer. On those releases a manual loop should handle `pause_turn`.

**Automatic execution.** The runner calls a tool function as soon as Claude asks for it. Sending email is a side effect, as are database changes and financial transactions. Such tools need validated inputs, and destructive operations need a person's approval first.

**Decision.** The agent uses a manual loop, with input validation and the approval check placed inline, just ahead of the call to `send_email`.

**If the runner were already in place,** gating would depend on the SDK. In TypeScript, `runner.pushMessages(...)` stops the function only when a `tool_result` is pushed for every call. In Python, `runner.append_messages(message, tool_results)` does not stop it. Leaving the loop with `break` does, though the call stays pending, so `runner.close()` should be called first. In C# the check belongs in `Run`, returning a "user declined" result, and in Go it belongs in the tool's handler.